Developers building Zoom integrations tend to run into the same gotchas with recordings, API behavior, SDKs and individual platforms. A list of these is bundled with the partner-built Zoom plugin for Claude, which helps plan, build and debug Zoom integrations and is found in Anthropic's knowledge-work-plugins GitHub repository. The list belongs to the plugin's general skill and carries the title "Known Limitations & Quirks".